A 204 response is what Slack gets back after an `@mention` in the Slack × Claude Managed Agents quickstart, while Claude goes on to run to idle on Anthropic infrastructure. Before returning that status, the app starts a Managed Agents session, which Anthropic keeps server-side, by calling `sessions.create` with metadata that records where the reply should go. The route in `managed-agents/slack` that receives the mention and does this work is `/slack/events`.